**Running a Managed Agents session with another prompt, no prompt, or another model**

To run a Claude Managed Agents session without the agent's system prompt, send null; to keep that prompt, send nothing; to swap it, send text within the limit of 400,000 UTF-8 bytes. A different model is chosen with either a `model_config` object or a string like `claude-opus-5-5`, and the agent's own model applies otherwise. The fields are `system` and `model` in an `agent_with_overrides` object, passed as `agent` to the beta endpoint `POST /v1/sessions`.

```json
{"type": "agent_with_overrides", "id": "AGENT_ID", "system": null}
```

This object clears the prompt and keeps the model.